An IT administrator oversees an agent-owned Claude remote session in which several colleagues take part. His script expects a person's ID on every turn and every approval, and it keeps flagging gaps as errors. The Compliance API's Retrieve remote session messages endpoint treats those gaps as normal.

The `sent_by_user_id` field names the human account that sent a turn, but it can be null even on an agent-owned session when the turn cannot be attributed to one human account, for example because no sender was recorded. For an entry holding a permission request or answer, it is set only where `decided_by` is `user`. That field tells who answered: `user`, `service` (Anthropic decided), `none` (nobody answered) or null. His script should accept nulls and remember that `user` does not show a person was present.